"Who can actually touch our billing details?" asks the founder of a furniture-rental marketplace. Nobody has a current answer, because the only record is a wiki table last edited months ago.

The Admin API, Anthropic's programmatic interface for managing an organization, can produce the real roster. In the Python SDK, `client.organization.users.list` returns the organization's members, and each user carries an `id`, an `email` and a `role`:

```python
client = anthropic.Anthropic()

users = client.organization.users.list(limit=10)

for user in users:
    print(f"{user.id}: {user.email} ({user.role})")
```

The default client reads an Admin API key from `ANTHROPIC_API_KEY` or an access token from `ANTHROPIC_AUTH_TOKEN`. The loop fetches further pages automatically, so every member is printed, not only ten. In a Claude Console organization, the `billing` and `admin` roles are the ones that can manage billing details, so those are the lines the founder should read.